CA certificate requirements and server certificate requirements are the two sets of rules for your own certificates on an MCP tunnel in Claude Enterprise. In the first set, which covers the certificate authority (CA), a requirement that names a certificate option, **Your own CA** or **Your own server certificate**, applies only to that option. The second set applies only when you issue the server certificate.